**`send`, `Send` and `send_message`**

`send`, `Send` and `send_message` are the per-language names of one method, which sends a turn on the SDK helper for message threads (beta, conversations that the Claude API stores briefly). The helper behaves the same in each of these SDKs.

| SDK | Call |
| --- | --- |
| Python | `thread.send({...})` |
| TypeScript | `await thread.send({...})` |
| Java | `thread.send("...")` |
| PHP | `$thread->send([...])` |
| C# | `await thread.Send(...)` |
| Go | `thread.Send(ctx, anthropic.BetaMessageThreadSendParams{...})` |
| Ruby | `thread.send_message({...})` |

The Rust SDK has the `thread` request parameter but no helper.